Workers aren't a precondition for starting a session on a self-hosted Claude Managed Agents server. A session starts whether or not a worker is polling its environment. The missing worker only matters at the first call that needs one, and at that point the session stalls without reporting an error. Keep a worker polling each environment to avoid this. MCP tools and web tools are exceptions, since neither needs a worker to run.